Six package ecosystems can be installed into a cloud environment through the Anthropic Terraform provider. Python packages go in `pip`, Node.js in `npm`, Go in `go`, Ruby in `gem`, Rust in `cargo` and Ubuntu/Debian in `apt`, each a list of strings under `config.cloud.packages` of the `anthropic_beta_environment` resource. A `type` field may also be given, and "packages" is its only value. With `limited` networking, `allow_package_managers` has to be `true`:

```terraform
cloud = {
  networking = { limited = { allow_package_managers = true } }
  packages   = { pip = ["pandas"] }
}
```

An update that leaves out `packages` keeps what was there.